**My Terraform outputs show a role called plain `anthropic-efs-ingest`, but the current EFS file puts extra characters in the role names. Should I apply over it to catch up?**

Leave it alone. That name comes from an older Enterprise Frontier Safeguards (EFS) setup file. The current file names roles with a 20-character digest made from `organization_id`, `user_profile_id` and `bucket_name`, and `anthropic-efs-ingest` lacks it.

Applying the current file in the directory where you applied the older one would delete those existing roles and cut off Anthropic's access to that S3 bucket. The rule is general: never apply the file in a directory where an older file was applied. Keep the roles as they are and contact Anthropic.